A yoga instructor has just installed a tool for editing her studio's website by chatting, and she's unsure what comes next. Is there a sign-in step before she starts asking for changes?

For the Flint plugin from the Claude plugin marketplace, there is. The plugin connects to the platform of Flint, an AI website builder, via MCP, and its listing puts authentication right after installation. The step has two parts. First she runs this command:

```
/mcp
```

Then she selects "Authenticate" for Flint.

The order the listing gives is install, authenticate, then make requests. Once she has authenticated, she can ask for changes in ordinary conversation or use the plugin's skill directly with `/flint:edit-site`, for example to add a page or update the text of a section on her Flint-managed site.